A law office administrator has been adding names to the file Claude reads at the start of each request, and it now runs for pages. He asks how long it ought to be.

According to the memory-management skill in Anthropic's productivity plugin, the tiered lookup approach keeps `CLAUDE.md` lean, at about 100 lines, while supporting unlimited scale in the `memory/` directory. Tiered lookup means checking `CLAUDE.md` first and turning to `memory/glossary.md` only when a term isn't found. The skill's working-memory format sets a target of about 50–80 lines in total and uses tables for compactness, for example:

```markdown
| Term | Meaning |
|---|---|
| PSR | Pipeline Status Report |
| P0 | Drop everything priority |
```

He can move the rarely used names into `memory/` and put what remains in tables like this one.